**An image description that stopped mid-sentence**

"The diagram uses" were the last three words of a sample response in the March 2024 Claude Cookbook LlamaIndex multi-modal example, and the sentence was never finished. The response described the Prometheus paper card, a diagram about an open-source LLM evaluator, after the prompt "Describe the images as an alternative text". No model was selected in the Python code. The single setting given to LlamaIndex's Anthropic multi-modal class was `max_tokens`:

```python
anthropic_mm_llm = AnthropicMultiModal(max_tokens=300)
```